A gym owner planning a spring promotion asks Claude for a rival studio's ads, and the rival turns out not to be in the ad library. He wants to know what his options are.

When a user wants ads from a brand missing from Spy Brands, QuickDesign's competitor ad library, the QuickDesign skill has Claude present three choices through `AskUserQuestion` instead of adding the brand automatically:

```
Brand X isn't in the Spy Brands library yet. How should we proceed?

  (a) Add it now — research the brand's Facebook page, register, scrape
      the first batch of ads (~10s). Recommended.
  (b) Try a different spelling — re-search with variants.
  (c) Skip — pick a different brand or abort.
```

Adding is the recommended option and takes about 10 seconds for the first batch. The skill still leaves the decision to the gym owner, because the add hits Meta Ad Library and inserts a public-database row.